**Q: A box showed up mid-conversation listing a plugin with an Add button. I never asked for one. Is Claude stuck waiting for me to click it?**

It isn't waiting. In a Claude Code cloud session, a card that names one or more plugins alongside an **Add** button is Claude recommending plugins it considers relevant to your task. Claude is allowed to offer these unprompted, so seeing one without having asked is normal. You're free to ignore the card entirely. Whether you add the plugin or leave it alone, Claude continues working on the task. Click **Add** only if you want the plugin, keeping in mind that it gets turned on for your claude.ai account.